**Q: Am I right that with the Livestorm plugin, Claude can look at sign-ups and actual attendance together, without me starting separate chats for each?**

Yes, that matches what the Livestorm listing in the Claude marketplace claims. It says Claude cross-references registration, attendance and session activity in a single conversation, "turning raw event data into next steps for marketing and sales." One of the listing's sample prompts depends on that combination: "Show me which registrants attended more than 30 minutes of yesterday's webinar and rank them by engagement". Answering it involves who registered, how long they attended and how engaged they were. The listing files that prompt under the heading Engagement & Lead Scoring.